# Worked Example: Growing an HR Agent One Step at a Time

A participant in Anthropic's `agent-sdk-workshop` chooses the Freeform ("Build Your Own") breakout and decides to build an HR or people-ops agent. The workshop suggests three components for that idea: `knowledge` for policy docs, `schedule` for interview coordination, and `memory` for candidate history.

She could enable all three immediately, but Freeform's suggested approach is to start minimal instead of designing everything up front.

**Run 1.** In `config.py` she uncomments only `knowledge` and writes a three-sentence system prompt:

```text
You help a people-ops team with hiring questions. Answer from the
company's policy documents. Say so when the policies do not cover a question.
```

She starts the agent from the repo root:

```bash
./workshop breakout freeform
```

**Run 2.** Her one addition is `schedule`, for interview coordination. She runs the command again.

**Run 3.** This time the addition is a single paragraph of prompt describing how interviews should be arranged. A paragraph counts as one step, just as a tool category or a sub-agent does.

**Run 4.** She adds `memory` for candidate history and runs once more.

All three suggested components are now in place, and she stops changing them. Her remaining runs go to rewording the system prompt. This follows the breakout's advice to iterate on the prompt more than on the components, because in most cases the component selection stabilizes quickly and prompt tuning is where the real work lies.